An older setup file passed along by a teammate is the wrong starting point for a new Enterprise Frontier Safeguards (beta) customer-owned storage bucket on Amazon S3. Earlier files create IAM roles with fixed names, and anyone who has already run one should consult the troubleshooting entry titled "Test setup says that Anthropic could not assume the verify role". A new bucket takes only the seven-role file supplied by the Claude Console's **Connect storage** dialog. Where that file's header and the dialog name different regions, build all resources in the region you entered in the dialog.